**Q: I'd guess MaestrIA's accuracy gain came from rewriting the system prompt. Is that how the eval score went up?**

No, the system prompt was untouched. MaestrIA, the home repair diagnosis app Benjamin Torralbo built for the Built with Opus 4.7 Claude Code hackathon, injects one JSON file into every diagnosis. It holds 17 diagnostic rules, 7 native Chilote woods, 16 terms of local trade dialect, 19 benchmark prices and 9 common mistakes of the craft, all distilled from hours of interviews with his carpenter father. That single file lifted his eval seven points, from 74% to 81% against a human master's judgment. It is also how MaestrIA can diagnose "rising damp on alerce wood siding" instead of a generic "wood damage."